`adspirer-search-google-ads` is the skill in Adspirer Search Ads, Adspirer's Claude plugin, that creates and manages Google Ads campaigns through Adspirer. It handles five campaign types: Search, Performance Max, Demand Gen, YouTube and Display. Its stated uses include Google Ads keywords, search terms, quality score, bid strategies and sitelinks.